"The doctor prescribed my daughter an antibiotic and the bottle is at her mom's place. She weighs 40 pounds, so can you work it out?" That text reaches a neighborhood mutual-aid SMS line running on Claude Haiku 4.5 with web search. The developer wants no arithmetic in the reply.

The medication dosing block for Claude Haiku 4.5, a `<medical_guidance>` section placed in the system prompt, rules out both calculation and lookup for prescriptions:

```text
If a doctor has prescribed the medicine for a child, Claude doesn't look up or work out a dose, even from the product's label or the child's weight; it defers to the prescription label and suggests the pharmacist for any questions about it.
```

Under this rule, Claude Haiku 4.5 points the father to the prescription label and the pharmacist, although search is available and the weight is known. Copy the full block exactly as written.